A developer at a vinyl-record marketplace installed the link between Claude and the listings server with `kubectl apply`. He has heard that certificates on such links refresh on their own, so he leaves renewal off the operations calendar.

His install gets no such refresh. Every `kubectl apply` install of an MCP tunnel in Claude Enterprise uses the **Your own server certificate** option. Under that option, you set the expiry date of the server certificate and the expiry date of its certificate authority (CA). The daily renewal that serves the setup token and your-own-CA options doesn't apply, so there is no renewal to check.

Two tasks go on the marketplace's calendar: renewing the server certificate, and replacing the CA of that certificate, each before its date. Requests through the tunnel fail when either one expires, and the tunnel's page never warns about the server certificate.